**Adding form validation to an internal Claude Tag admin tool. Any max lengths I should enforce?**

Two settings have character limits in the Claude Tag API (beta, available to Claude Enterprise organizations only). The `instructions` text can be up to 8,192 characters, and `model` can be up to 128.

Trim before you count the instructions. The 8,192 limit is measured after leading and trailing white space is removed, so a trailing newline from a text box doesn't use up the allowance. Length isn't the only test for `model`: it must also be a model ID or a model line, such as `opus`, that your organization can use with Claude Tag. Catching problems in the form helps, since one refused value prevents every setting in the request from being stored.